To get an internal contract-drafting tool running quickly, a construction firm's developer intends to connect a scratch bucket now and swap in a properly named one next quarter. She also hopes to reuse the scratch bucket for another of the firm's Anthropic organizations later.

That plan runs into limits of Enterprise Frontier Safeguards (EFS), a beta feature on Claude Platform on AWS. After a bucket is saved under **Safety Case and Transcript storage**, the setting that decides where readable Transcripts and Safety Cases go, it can't be cleared while the workspace is on EFS. Moving to a different bucket starts with asking your Anthropic account team.

A second limit concerns ownership. Once a workspace uses the bucket, the bucket is tied to that organization, and its storage destination can't be deleted. The tie should be treated as permanent. She should connect the long-term bucket from the start and plan it for one Anthropic organization only.